Mei is building an internal tool at a publishing house that runs on Claude Enterprise. The tool should flip a company-owned Plugin to mandatory for certain departments, and she needs to know what kind of key to ask the administrator for.

The call she needs is Set Plugin Installation Setting in the Plugins API, `POST /v1/organizations/plugins/{plugin_id}/installation_settings/{target}`. Its accepted credential is an Admin API key that carries the `write:plugins` scope. So Mei's request to the administrator has two parts: the key must be an Admin API key, and `write:plugins` must be among its scopes.

Her tool then passes the key as a bearer token:

```bash
-H "Authorization: Bearer $ANTHROPIC_API_KEY"
```

The Plugins API works only for Claude Enterprise organizations, not for Claude Platform (Claude Console) organizations or those with HIPAA readiness enabled.